A multiplayer text-adventure server relays Claude's narration to many players at once. It forwards each streamed event and never looks at the assembled reply, and the developer wants to trim memory use.

The Anthropic TypeScript SDK has two ways to stream. The helper `client.messages.stream(...)` adds event handlers and builds up a final message object. The alternative, `client.messages.create({ ..., stream: true })`, returns only an async iterable of the stream's events, which is an object read with `for await`. It uses less memory because it builds no final message.

```typescript
const client = new Anthropic();

const stream = await client.messages.create({
  max_tokens: 1024,
  messages: [{ role: "user", content: "Describe the cave entrance." }],
  model: "claude-opus-5-6",
  stream: true
});
for await (const messageStreamEvent of stream) {
  console.log(messageStreamEvent.type);
}
```

Since the game server only passes events along, `stream: true` suits it. A feature that needs the complete message is better served by `client.messages.stream(...)`.